# House rules for a chat service that stores Claude Fable 5.2 transcripts

These rules suit a service that saves conversations, rebuilds the `messages` array for each Messages API call, and sends Claude Fable 5.2's `thinking` blocks back. Such requests face a prefix check, which fails with a 400 error when content ahead of a thinking block has changed.

1. **Only append.** New turns go at the end of the history, and earlier ones are never rewritten.
2. **Freeze `system` and `tools`.** Both stay fixed from the first request of a session to the last.
3. **Send changes as messages.** A new instruction or a tool change travels in a mid-conversation system message (`role: "system"`), on platforms where those are available.
4. **Shrink context on the server.** Use server-side compaction or context editing to trim a long conversation.
5. **Require a tool the same way.** When one turn must call a particular tool, add a mid-conversation system message after the latest `user` turn. Name the tool, state that the call is required for this turn, and tell Claude to open its response with it. Because prior turns are untouched, their thinking blocks and prompt cache hits survive.
6. **Let bugs surface.** `prefix_mismatch_behavior` is `"error"` by default, and it stays that way in production if a mismatch can only mean a bug. During a fix, `"drop_block"` with the `thinking-binding-controls-2026-08-01` beta header lets requests continue without the affected reasoning. It is a temporary measure, since dropping blocks can raise output tokens.
7. **Record the producing account.** The API drops Claude Fable 5.2 thinking blocks that came from another account. Replay each saved transcript through the account that produced it, or one linked to it.